Anthropic's Business Associate Agreement (BAA) covers an organization's use of Anthropic products only when two requirements are both met. The organization must sign the BAA, and it must access the products through their HIPAA-ready configurations, such as HIPAA-ready API access or a HIPAA-ready Claude Enterprise plan. For Claude Code, zero data retention (ZDR) also satisfies the second requirement. Meeting both requirements does not shift legal accountability: the organization is still responsible for making sure its use of these services complies with applicable legal obligations.